**When a filter on Claude for Government audit events seems to do nothing**

If a request meant to narrow results by event type or by who acted comes back without that filter applied, check the parameter names for square brackets. The Claude for Government Compliance API ignores `activity_types` and `actor_ids` when `[]` is missing. The working forms are `activity_types[]` for event types and `actor_ids[]` for actors, each written once per value:

```http
GET https://<claude-for-government-host>/gateway-api/v1/compliance/activities?actor_ids[]=<first-actor-id>&actor_ids[]=<second-actor-id>
x-api-key: <your-compliance-api-key>
```